A hospital supply coordinator needs to know which items ran short most often last winter. He cannot write database queries, and part of what he needs sits in tables while the rest is in unstructured records. He also wants to check where any figure came from before he passes it on.

The Databricks Genie connector for Claude splits this work in two. Claude sends his question to Genie in natural language. Genie then searches the enterprise's data, both structured and unstructured, and writes the SQL itself, so the coordinator does not have to. The answer that comes back is grounded in the Genie ontology and carries deep links to the Databricks sources that it cites. By following those links, he can open the cited sources in Databricks and see what the answer rests on.